The EvidenceChain™ Delivery Agent at ABC Legal took over a weekly chore that an account manager used to do by hand. One customer wanted specific records pulled on an ongoing basis from EvidenceChain.com, ABC Legal's proprietary site where courts, plaintiffs and defendants look up the record of a service completed in the field. The agent pulls a database report for matching jobs, retrieves each PDF with a browser built into the Claude Managed Agent, and delivers it daily to the customer's FTP server. The account manager who set it up had never automated anything and built it in about an hour by describing it to Claude Code.